The runbook for a sailing weather-briefing service needs a timestamp: from what moment can the team count on views by Anthropic staff being logged? The developer's draft uses 9:00, the minute the logging was switched on for the workspace.

The feature is Access Transparency on Claude Platform, which records covered views of your data by people at Anthropic as `anthropic_access` events in the Compliance API Activity Feed. Recording starts within 2 hours after Access Transparency turns on, so it isn't necessarily running in the first minute. For a 9:00 activation, the time to write down is 11:00.

A separate delay affects delivery: an event can reach the Activity Feed up to 2 business days after the access that it describes.